**Q: I fetched a repo by URL, checked out `FETCH_HEAD`, and ran `/code-review ultra`. Refused. I expected it to review all the files when there's no base branch. Why didn't it?**

Your checkout has no branches or other refs, and Claude Code refuses ultrareview, its research preview cloud code review, in that state. A detached HEAD created by checking out `FETCH_HEAD` after fetching a URL is one such checkout. The refusal suggests creating a branch first, so do that before running the command again.

The fallback you have in mind does exist: when a repository has no base branch, or your branch shares no history with it, ultrareview can review every tracked file, given a full clone. A checkout with no refs at all is refused instead.